An administrator asked "how are our people using Claude?" about a Claude Enterprise organization finds the answer at claude.ai/analytics, the Analytics dashboard in claude.ai. The question "what have we used and spent?" about a Claude Console organization is answered in the Claude Console instead, at platform.claude.com/spending/api-usage and platform.claude.com/spending/cost, which are the Usage page and the Cost page.